**I assumed the session budget was a hard ceiling, but our cost went over it. Bug?**

This can happen in a Claude Managed Agents session with async tools. When the session reaches its budget, new calls don't run. Work already under way is treated differently: open scripts and their open calls can continue, and a call that you allow still runs. The list cost can therefore pass the cap.

Plan the cap in advance as well. The `budget` has to be set when you create the session, because it can't be added later, although an existing one can be raised or removed. Its amount is in cents, so "500" means $5.